**Glossary: the vocabulary of an Enterprise Frontier Safeguards workspace**

These terms appear when an Organization Admin configures Enterprise Frontier Safeguards (EFS), a beta feature of Claude Platform, in the Claude Console.

**Anthropic Human Review.** A workspace setting that EFS doesn't allow to remain on. The Claude Console switches it off for the workspace when the EFS selection is saved.

**Safety Case.** An item that Anthropic sends to your organization for review. Because Anthropic Human Review is always off under EFS, that review belongs to your organization, so decide which people on your team will do it.

**Sealed Safety Data.** Prompts, responses, and model reasoning, encrypted in Anthropic's format. Owning the bucket that holds it doesn't make it readable to your team.

**Sealed Safety Data storage.** The first of a workspace's two storage settings. It determines where Anthropic sends Sealed Safety Data, and EFS requires your own bucket here.

**Safety Case and Transcript storage.** The second storage setting, which is optional. It determines where Anthropic sends the Transcripts and Safety Cases that your team can read. The bucket chosen for the first setting can be chosen for this one as well, either during setup or afterward.

**Not copied to your storage.** A value of **Safety Case and Transcript storage** in which no bucket of yours is selected. A workspace left at this value gets Safety Cases to your team only if the organization has access to the Safety Cases API.

The last two entries matter for the review duty in the first two. An organization that leaves the optional setting at **Not copied to your storage** and lacks Safety Cases API access is still responsible for review, yet its team receives no Safety Cases.